The length rule for Strategic Fit Analysis in S&P Global's Corporate Development tear sheet (tear-sheet skill, anthropics/financial-services) is 2-3 sentences per bucket, described as "a hard constraint, not a suggestion." Each bullet opens with the insight and backs it with one specific data point. Detail beyond 3 sentences moves to Integration Considerations, a later part of the tear sheet. The skill's reference says actual outputs frequently balloon to 5-7 sentences per bullet and names this the primary driver of page 3 spillover.